"Do I need one tool or two?" asks a freelance web designer who keeps a project memory file for each client site. Some files have fallen behind the code, and others lack details that only came up while working.

Anthropic's CLAUDE.md Management Plugin answers with two complementary tools, each built for a different purpose. The first is a skill named `claude-md-improver`, which keeps CLAUDE.md aligned with the codebase and suits periodic maintenance. The second is a command, `/revise-claude-md`, which captures session learnings and suits a session that revealed missing context.

For a file that has fallen behind the code, the designer asks the skill:

```
"audit my CLAUDE.md files"
```

For details that surfaced during work, the designer ends the session with the command:

```
/revise-claude-md
```

Both tools come in the same plugin.